During a single incident review, an on-call engineer wants Claude Code to keep the conversation unsummarized, both as it grows and while she steps out to take calls. Her normal settings suit her on other days, so she is looking for something that affects only this session.

The environment variable `DISABLE_AUTO_COMPACT` is that per-session override. It turns off auto-compaction, which summarizes a conversation as its context fills, and it turns off idle compaction along with it. Idle compaction is the feature that summarizes a long conversation after about an hour without a request.

The variable covers both features together. If she wanted to stop only compaction while idle and on resume, the tool would be `"idleCompaction": false` in a settings file, a key that requires Claude Code v2.1.290 or later.